Four tools make up the toolset of a Claude marketplace plugin for finding and hiring local home service professionals. Two of the names end in `home_service_pros`: `Search_home_service_pros` and `filter_home_service_pros`. The other two start with `get`: `get_reviews_for_pros` and `get_category_recommendations`. All four belong to the Thumbtack plugin, which integrates Thumbtack into Claude for home projects.